Suppose an extraction with Claude on Amazon Bedrock already returns an article's title, author and topics, and a count of the topics is now wanted too. Rewriting a schema is unnecessary if the fields are defined in the prompt, where a single added line covers it:

```python
"num_topics": int # Number of topics mentioned
```

Prompt-only updates like this are the real advantage of the flexible schema approach, which relies on a generic `to_json` tool that takes any object structure.